**Q: Two flagged messages out of a whole queue return 404. Are they gone for good?**

Not necessarily, because this error can be temporary. When only some Safety Cases API message reads (requests to read a flagged message) return 404, check the request against the limits on message reads, then try again later.

A 404 that lasts has several possible causes. On Claude Platform, Claude Platform on AWS, and Claude Models on Google Cloud (Anthropic managed) alike, the message may have expired, may no longer be flagged, or may be listed in none of your Safety Cases. Each platform has further possible causes, such as those involving user profiles. If the message stays unreadable, investigate it through its Transcript or your own logs.